**Q: Did Anthropic really call Claude Code its first AI agent?**

It did. Anthropic's page for the on-demand webinar "Claude Code Live: Origin story, live demos, & best practices" invites viewers to join the creators of Claude Code "for a behind-the-scenes look at Anthropic's first AI agent." The description is Anthropic's own, and it refers to Claude Code. That webinar is a technical session in which Claude Code's creators discuss how the product was developed and which challenges they overcame, with Cat Wu, Boris Cherny and Cal Rueb of Anthropic listed as the featured speakers.